Running a script or build directly against files on a Windows network drive requires shell commands to reach that drive. In Claude Desktop on third-party (3P), they do when two things were true at sandbox start: the drive was already mapped to a letter, and it was reachable. The sandbox VM then mounts the attached folder next to the local ones, so shell commands work along with file tools. A folder below a DFS link stays out of reach for shell commands regardless.